**Q: I'm new to Claude Academy and asked Claude something about a lesson yesterday. I can't find it in my Claude chats. Where did it go, and will Claude remember it?**

It's expected that you can't find it. When an organization member asks Claude a question in Claude Academy (the feature controlled by the "Claude in Academy" admin setting), neither the question nor the answer is written to chat history, whether in Academy or in Claude. The exchange also stays out of memory, and it isn't used for training models. That doesn't mean nothing is kept: questions and answers are retained according to the data retention settings your organization already has.